The command `cat data.txt|grep x` slips past a Python validator that looks for shell operators among `shlex.split` tokens, since the pipe is hidden inside the token `data.txt|grep`. Such an allowlist check stops chaining, pipes and redirection only when the operator is surrounded by spaces, so it catches blunders without enforcing a boundary. What actually controls commands from the Claude API bash tool is isolation: put the entire bash session inside a container or virtual machine.